If a Claude user profile update that marks a customer as eligible for zero data retention (ZDR) is rejected, match the cause to the status. A credential without the required role yields `403`. So does an organization that isn't able to mark customers; verify then that your company accepted the terms and that the credential comes from the organization serving your customers. An unpublished or retired `elst_` list version, or missing access to Anthropic's eligibility list, yields `400`. A failed access check on Anthropic's side is worth retrying and shows up as `503`.